A DevOps engineer moves a TypeScript Agent SDK job from her laptop into a container, and Claude Code exits immediately. The container runs as root, the job skips permission prompts, and it also insists on sandboxed execution, so she has two suspects.

The `startup_failure_reason` field on the result message (Agent SDK v0.3.274 or later) names the cause, and setting `CLAUDE_CODE_STARTUP_FAILURE_RESULTS` to `1` in the `env` option delivers it for every reason. `bypass_root` means bypass permissions mode was requested while running as root. `sandbox_required_unavailable` (Agent SDK v0.3.314 or later) means the sandbox can't start in a session that requires it, such as one with `failIfUnavailable` on. For that value, the text in `errors` can end with `Set sandbox.failIfUnavailable=false to allow unsandboxed execution.` Following that hint permits running without the sandbox, so she should decide whether the job can accept that.